**"Add member" is unavailable although a Claude Team plan shows free seats**

When a Claude Team plan displays available seats but "Add member" cannot be used, either revoke the invitations that nobody is going to accept or have an Owner or Primary Owner buy more seats. Invitations that are still open take up room under the organization's seat limit, because pending invitations are counted against it.